Project visibility and sharing in Claude are features for users on Team or Enterprise plans. They control who in an organization can view and use a project. One of the options, making a project public to everyone in the organization, depends on an organization-level condition: public projects can be disabled, so that option assumes they are enabled for the organization.